**How does an MCP server usually work out who opened its elicitation URL?**

*Once the user leaves the MCP client and lands in a browser, I lose track of them. What's the normal way to tell who it is?*

The typical approach leverages the MCP authorization server to identify the user, through a session cookie or an equivalent in the browser.

Some background: URL mode elicitation in the Model Context Protocol (MCP) sends a user to an external URL for a sensitive interaction. Since an attacker could pass that URL to a victim, the 2026-07-28 specification says the server **MUST** verify the identity of whoever opens it before accepting information. The verification is mandatory, while the cookie-based method is described as the usual way to do it. A server that isn't web-accessible and can't use a session cookie has to use a different mechanism.